A timeline with owners and dates can be produced from a plan that starts out messy and is only spoken aloud. Anthropic's Claude changelog describes this use: someone talks the plan through out loud, and Claude can arrange it into that timeline. The capability belongs to Claude Whiteboards, a beta feature announced on November 10, 2026 that puts a team and Claude on one shared board.